**Plenty of our teachers already verified for Claude for Teachers on their own with their district email. Do those accounts just stay outside the district's organization?**

No. Claude for Teachers for schools and districts uses domain capture for this case: teachers who already verified on the school or district's domain move into that school or district's centrally managed account. Connecting the organization's email domain is one of the steps an administrator completes during setup, along with getting verified, accepting the K-12 terms and student data privacy agreement, and connecting single sign-on.